**Above Security and Artemis Security**

Above Security and Artemis Security both integrate with the Claude Compliance API for investigation work. Above Security brings enterprise Claude activity, namely claude.ai chats and Claude Code, Cowork and remote Cowork sessions, into its AI-powered insider risk platform. Its integration is read-only and privacy-preserving. Artemis Security ingests Compliance API data to detect and investigate malicious behavior, correlating Claude activity with the rest of the environment.